**Q: If I skip the intervention step and go straight to Step 4 of Anthropic's clinical-trial-protocol skill, it's supposed to stop me, right?**

Right. Step 4 (operations and statistics) tells Claude to begin by reading `waypoints/02_protocol_metadata.json` and confirming that `step_3_status` is "completed". It also has Claude check that `waypoints/02_protocol_foundation.md` (Sections 1-5) and `waypoints/03_protocol_intervention.md` (Sections 6-7) exist. When Step 3 is not complete, the skill instructs Claude to show this error and exit:

```
Error: Step 3 must be completed before Phase 4.
Phase 3 status: [current status]

Please complete Step 3 first to generate intervention details (Sections 6-7).
```

If the check passes, Step 4 moves on to calculating the sample size.